A solutions engineer joining a deal late wants a fast look at who works at the customer, and he wonders whether the short list of names on the account record can be treated as a priority order.

It can't, according to the account-research skill in the Common Room plugin. The Organization property `topContacts` returns up to 5 names and titles with no scores, and it can still list people who have left the company. The skill gives it two jobs: a quick "who's there", which fits the engineer's first need, and a departure check, where names from `topContacts` are compared with current employees. It is not used as the ranked contact list. For a ranking, Claude runs a separate commonroom_list_objects query on Contact, sorted by a contact lead score where the workspace has one.